**Q: A colleague mentioned a plugin called Subtext in the Claude marketplace. I assumed it was a community add-on that nobody at Anthropic had checked. Is that right, and what does it actually do?**

That assumption is mistaken. The Subtext plugin, listed in the Claude marketplace at claude.com/marketplace/plugins/subtext, carries the "Anthropic verified" label. Its listing describes two jobs: reviewing Subtext session recordings and managing privacy rules. In the listing's own words, it lets you "Review Subtext session recordings and manage privacy rules." If you want to look at how the Subtext plugin is built, its marketplace page also includes a "View source" link to the plugin source.